`strictPluginOnlyCustomization` is an admin setting that Claude Desktop v19.56994.1 (2026-12-22) added for third-party (3P) deployments. With the value `["mcp"]`, it keeps out MCP (Model Context Protocol) servers that come from users' and repositories' Claude Code files. Having a server in `managedMcpServers` did the same, but only until January 6, 2027, at the earliest. To keep those servers out after that, admins were told to update all devices to 19.56994.1 and then set the key.